**Q: Can I force a particular tool call and tune `temperature` freely while Claude Sonnet 4.6 has a thinking budget on?**

Both are restricted. With extended thinking on the Claude API (thinking type `"enabled"` plus `budget_tokens`), the `tool_choice` field supports only two options, `auto` and `none`, so forcing a particular tool isn't available. The sampling parameters `temperature`, `top_p`, and `top_k` are limited while thinking is on, so settings from a request without thinking may not carry over. These restrictions come with the extended thinking mode on the models that support it, including Claude Sonnet 4.6, Claude Opus 4.5, and Claude Haiku 4.5. Extended thinking is also marked deprecated on Claude Sonnet 4.6.